Setting `--limit` on a list command of the Anthropic CLI (`ant`) does not bound how many results come back. That flag controls the size of each page the server sends, and `ant` list commands auto-paginate across the Claude API's pages. To stop at a fixed overall count, use the flag that caps the total: `--max-items N`. For instance, `ant models list --max-items 5 --format json` yields no more than five results.